Concurrent changes to the installation settings of a single Plugin are processed in sequence by the Plugins API, which serves Claude Enterprise organizations. Some of the simultaneous requests may be left unapplied and receive a `503` response with `x-should-retry: true`. For this reason a client sends a Plugin's installation-setting writes one at a time. Deletions belong to that set of writes, so the rule covers `DELETE /v1/organizations/plugins/{plugin_id}/installation_settings/{target}`, the Remove Plugin Installation Setting endpoint.